# Briefing: Deploying Claude for Outlook on AWS Bedrock

**Context.** Anthropic's `claude-for-msft-365-install` plugin includes `/claude-for-msft-365-install:setup`, a wizard in which Claude takes an enterprise admin through cloud provisioning (Vertex AI, Bedrock, Azure AI Foundry or an LLM gateway), admin consent and manifest generation. It ends with a customized `manifest.xml` that is deployed via the M365 Admin Center. This briefing covers what an organization on Bedrock needs when Outlook is in scope.

**Bedrock connection.** The `bedrock` path has the Claude Office add-in call AWS Bedrock directly. It requires an IAM OIDC provider and a role, and the manifest records them through `aws_role_arn` and `aws_region`.

**Entra single sign-on.** Bedrock also needs `entra_sso=1` in the manifest, since the add-in obtains the user's Entra ID token to authenticate. The same setting applies to per-user config delivered by a bootstrap endpoint or by extension attributes.

**A separate manifest.** Outlook does not share the manifest used for Excel, Word and PowerPoint, and it brings extra prerequisites.

**Supported models.** On a third-party platform, Claude for Outlook works only with Claude Opus 4.7 and later and Claude Sonnet 5 and later. A successful connection does not prove the setup is sound: where only older models are enabled, the add-in connects and then every message fails.

**Microsoft Graph consent.** Outlook requires Microsoft Graph admin consent. A Global Admin opens one URL and clicks Accept. The wizard handles this before it generates the manifest, so it can learn which app the organization uses. Anthropic's app needs no `graph_client_id`; an organization using its own Entra app must supply that value.